No Console Admin API key on Claude Platform becomes single-purpose by gaining access to the beta Safety Cases API. Alongside listing, reading, and responding to its organization's Safety Cases, the key continues to do everything else that a key of this type does, and managing workspaces is one example. Treat it as an admin credential: limit who holds it, and delete keys that are not needed.